# Worked example: throwaway subagents with `claude --agents`

Suppose you want to try a reviewer and a debugger in Claude Code without creating any files. The `--agents` flag takes subagent definitions as JSON at launch. They vanish with the session and nothing is saved to disk, which suits quick tests and automation scripts.

On macOS, Linux, or WSL, one call defines both:

```bash
claude --agents '{
  "code-reviewer": {
    "description": "Expert code reviewer. Use proactively after code changes.",
    "prompt": "You are a senior code reviewer. Focus on code quality, security, and best practices.",
    "tools": ["Read", "Grep", "Glob", "Bash"],
    "model": "sonnet"
  },
  "debugger": {
    "description": "Debugging specialist for errors and test failures.",
    "prompt": "You are an expert debugger. Analyze errors, identify root causes, and provide fixes."
  }
}'
```

Windows PowerShell wraps the JSON in a here-string instead:

```powershell
claude --agents @'
{
  "debugger": {
    "description": "Debugging specialist for errors and test failures.",
    "prompt": "You are an expert debugger. Analyze errors, identify root causes, and provide fixes."
  }
}
'@
```

The top-level keys, `code-reviewer` and `debugger`, are the agent names, and a name shouldn't begin with `-`. Inside each definition, `prompt` holds the system prompt, playing the role that the markdown body plays in a file-based subagent.

To extend a definition, use any of these frontmatter fields: `description`, `tools`, `disallowedTools`, `model`, `permissionMode`, `mcpServers`, `hooks`, `maxTurns`, `autoCompactWindow`, `skills`, `initialPrompt`, `memory`, `effort`, `background`, `omitClaudeMd`, and `isolation`. Adding `color` or `experimental` has no effect, since Claude Code ignores those two here without rejecting the definition.

Once the JSON outgrows the command line, save the same object in a file and pass its path:

```bash
claude -p --agents ./agents.json "Review my changes"
```

That form needs Claude Code v2.1.281 or later and non-interactive mode. An interactive session refuses a file path.